CPT® licensing applies to the fraud-detection skill in Anthropic's Claude for Healthcare plugin. CPT codes and descriptions are copyright American Medical Association (AMA), and using CPT in the tool requires a valid AMA CPT license, which payers processing claims typically hold. The NCCI, PFS and MCD datasets that the tool ingests carry the AMA's standard license notice, visible in the header of any fetched NCCI file. The tool does not redistribute CPT content; it reads the files that the user fetches under the user's own license.